Omitting `workspace_id` from a Workload Identity Federation exchange at Claude Platform's `POST /v1/oauth/token` makes the server scope the minted token to the federation rule's sole enabled workspace. Rules enabled for all workspaces or for more than one require the field. To ask explicitly for the organization's Default Workspace, send that workspace's tagged ID:

```json
"workspace_id": "wrkspc_..."
```

The literal `default` also works, both in this field and in the SDK variable `ANTHROPIC_WORKSPACE_ID`, but it is deprecated in both places.